**If I bring my own encryption key to Claude Platform, are my prompts and uploads covered by it?**

Yes. With customer-managed encryption keys (CMEK) on Claude Platform, message content is encrypted with your key. Files and attachments are covered too, and the route they take doesn't matter: a file sent inline with a request and a file uploaded with the Files API are both encrypted with your key. The same holds for your MCP configuration and your tool configuration. Keep in mind that this coverage applies to data written after your key takes effect. Anything stored before that point remains encrypted with Anthropic's key.